**Decision guide: does your app need to think about sign-in connections?**

In Sign in with Claude (a Beta Service), a sign-in connection records a lasting link between your app and one user's Claude account. These questions show whether it applies to your work.

*Do you need the user's details only at the moment of sign-in?* Follow the steps for signing users in. A sign-in without offline access, the approval that lets your app keep its access, produces no connection at all.

*Did an organization link your app for billing?* That falls under managing linked customers. A sign-in connection, as made by a sign-in that asks only for sign-in scopes, is the user's own and does not belong to an organization.

*Do you keep refresh tokens?* Then connections concern you directly. Once a user approves offline access, Anthropic creates the connection, and it holds the tokens from that sign-in and from all later refreshes. The same goes for three related jobs: telling a user whether your app is linked, cutting off one user after something like a leaked token, and explaining a refresh error where refreshes previously worked.

*Can the same user sign in more than once?* A user never has more than one sign-in connection with your app, so a repeat sign-in does not add a second. The outcome depends on offline access:

| Later sign-in | Effect on the existing connection |
| --- | --- |
| With offline access | Same ID, new scopes, earlier tokens end |
| Without offline access | Connection and tokens stay as they were |

Because the first row retires older tokens, keep just the newest refresh token for each user.